# Three surprises after switching an Admin API job from a key to an `org:admin` token

A Console organization often moves its administration jobs from an Admin API key to an OAuth token with the `org:admin` scope. The reason is coverage: on Anthropic's Admin API a key reaches most endpoints, while the token reaches nearly all of them, the OAuth-only ones included. Three things can still go wrong after the move.

**Surprise 1: the OAuth-only endpoints still reject the job.**
*Cause:* `ANTHROPIC_AUTH_TOKEN` was exported, but `ANTHROPIC_API_KEY` stayed in the environment. The default SDK client and the `ant` CLI read both variables without being told to, and they prefer the API key whenever both are set.
*Fix:* clear the key in the shell that should use the token.

```bash
unset ANTHROPIC_API_KEY
```

**Surprise 2: a step that reads the Activity Feed stops working.**
*Cause:* the Compliance API's Activity Feed falls outside the token's coverage. It takes an Admin API key.
*Fix:* run that step in its own shell with the key in `ANTHROPIC_API_KEY`.

**Surprise 3: organization webhooks become unusable.**
*Cause:* the token is bound to a workspace other than the Default Workspace, and such a token cannot use `/v1/organizations/webhooks`.
*Fix:* return to an Admin API key for that step, or use a token bound to the Default Workspace or to no workspace. To obtain an unbound token, log in under a profile that has not been used before, request `org:admin` and no other scope, and pass the base URL:

```bash
ant auth login --profile unbound-admin --scope "org:admin" --base-url https://api.anthropic.com
```

The profile name `unbound-admin` is only an example.